# Decision guide: choosing a state sync pattern for Zoom Apps Collaborate mode

Collaborate mode shares a Zoom App's state among meeting participants in real time. The Collaborate mode guide in the Zoom plugin for Claude (in Anthropic's knowledge-work-plugins repository) offers three ways to synchronize that state: a Socket.io server relay, message passing through the Zoom Apps SDK, and a CRDT built on Y.js. Three questions lead to the guide's recommendations.

**Does the app have a backend?** The guide says the server relay pattern is best for apps that do, and it makes the server the source of truth. In its example the frontend emits `join-room` with the meeting UUID as `roomId`. It then sends each change as a `state-update` event carrying `{ key, value }` and applies incoming changes through `socket.on('state-update', ...)`.

**Should the app work with no server at all?** SDK message passing needs none. Every participant calls `await zoomSdk.connect()`, and an `onConnect` listener signals the connection to other instances. State then goes to all connected instances by direct peer messaging with `zoomSdk.postMessage()`.

**Will people edit text or a whiteboard together?** For collaborative editing the guide prefers the CRDT pattern, because it gives conflict-free resolution. The code imports the `yjs` and `y-webrtc` packages, creates a `Y.Doc`, and attaches a `WebrtcProvider` that takes the meeting UUID as its room name and a `signaling` server URL.

The third choice comes with a warning. Zoom's texteditor sample app, at github.com/zoom/zoomapps-texteditor-vuejs, relies on public Y.js signaling servers. The guide says that for production you should host your own signaling server.